# What You Edit, What You Measure, and Who Diagnoses

A hillclimb on a Claude-powered app repeats a cycle of running an eval, reading transcripts and making a change. Three separate choices shape that cycle.

The first is the lever. It may be the system prompt, tool descriptions, the agent loop or harness code, the model or its API parameters (`effort`, `thinking`, `max_tokens`), a skill or instruction file, or all of them together.

Picking a skill or instruction file raises a follow-up question, since such a file can reach the model by two routes during the eval. Appended straight into the system prompt, it is present on every case, and the score answers "is the content good?" Loaded through the app's real skill-discovery path, it must be located first, and the score also reflects whether the model finds and uses it. Neither route is wrong. They measure different things, so the user picks one and the eval runner is made to match.

The second choice is the diagnostician. The *model under test* produces the outputs that get scored. The model that reads the transcripts and proposes edits plays another role, and nothing requires the two to be the same. Assigning diagnosis to a stronger model is often worth it.

The third choice is the form of the change. Adding a paragraph of instructions is only one option. A helper script, a code snippet or a worked example is the better edit whenever it would guide the model more effectively than further prose. If transcripts show date ranges being miscalculated, for instance, a small script that computes them is a legitimate proposal.

The diagnostician and the form of the change can be chosen freely unless the user objects. The lever and the skill route are the user's decisions.